**`stop_sequences` plus Resumable Messages: any interaction?**

Sometimes. With Resumable Messages, a Claude API beta enabled through the header `resumption-2026-10-08`, some requests that use `stop_sequences` can pause only directly after a server tool call or a server tool result. This applies to some of those requests, not to all of them.

Three other kinds of request have the same restriction:

- requests with a strict tool
- requests with an output format
- requests to a model that can't continue an incomplete block

If such a request stops at `max_tokens`, `server_timeout` or `pause_turn` without a resumption token, `stop_details` contains a `resumption` field whose type is `unavailable`.